# How to work through an unlabeled backlog in an MCP SDK repository

Suppose you maintain a Model Context Protocol (MCP) SDK and have a queue of issues without labels. The MCP SDK tier rules define status labels, of which an issue gets one, and priority labels for actionable issues. This routine applies them.

**Look for security reports first.** Check the CVSS score (a vulnerability severity score) of each reported vulnerability. At 7.0 or above, meaning High or Critical severity, the issue is `P0`. The other route to `P0` is a core functionality failure that prevents basic MCP operations, so pull those reports out as well.

**Mark the issues that may be stale.** An old report might describe behavior that has since changed. When you can't tell whether an issue is still relevant, give it the status `needs confirmation`.

**Mark the issues that can begin.** Where the description gives someone enough information to start, use the status `ready for work`.

**Rank the middle of the queue.** Moderate issues take the priority `P2`, and so do valuable feature requests. A well-described request for a useful new feature could therefore carry the type `enhancement`, the status `ready for work` and the priority `P2`.

**Watch the clock.** Triage response time runs from the creation of an issue to its first label. Tier 1 SDKs must triage within 2 business days and Tier 2 SDKs within a month, while Tier 3 has no requirement. An SDK may also be moved to a lower tier if issues remain unaddressed for two months.